How far back per-user cost can be queried in a Claude Enterprise organization is bounded twice. Nothing before 2026-01-01T00:00:00Z is accepted, and a first-page request cannot begin on a UTC day more than 456 days before today's UTC date. Both limits govern the beginning of the range, which is inclusive and is written as an RFC 3339 timestamp with a timezone. On the legacy `GET /v1/organizations/analytics/user_cost_report` endpoint, that mandatory parameter is `starting_at`.